**Five mistaken beliefs about the `anthropic` crate, corrected**

Each belief below concerns the Anthropic Rust SDK, the beta library for calling the Claude API from Rust. A Cargo feature is an optional part of the crate that you switch on for your build.

**"The `aws` feature is how I get Amazon Bedrock."** It isn't. `aws` supplies the client for Claude Platform on AWS. The two Amazon Bedrock clients, for `bedrock-mantle` and for `bedrock-runtime`, both come from the `bedrock` feature.

**"The SDK connects through my system's TLS library."** By default it uses rustls. The system library takes over only when you turn on `native-tls`.

**"The tracing feature is called `opentelemetry`."** The name is longer, and the suffix belongs to it:

```bash
cargo add anthropic --features opentelemetry-0_33
```

With this feature, the SDK emits one span per request to the OpenTelemetry tracer provider that your application registers.

**"My requests have no API version, because my code never sets one."** Every request to the Claude API uses an API version. The SDK release described here sends `2026-10-21`.

**"The feature table on the SDK's documentation page is complete."** That table shows only some of the features. The crate's reference at https://docs.rs/anthropic lists the others, and its `telemetry` entry shows how to set up the OpenTelemetry spans.